An estimate that still charges $0.20 USD per million cached tokens read would double the cache-read line for one Claude Platform model, because that was its launch price and the current one is $0.10 USD. The model is Claude Sonnet 5.5. When estimating prompt caching costs for a different model, look up that model's own rate, since no single cache-read price holds across all of them.